While setting up a tool through Claude Code in his terminal, Ravi saw a command fail. A new prompt then asked about running it again, and its title contained the word **unsandboxed**.

Ravi has Bash sandboxing on, so Claude's shell commands run within operating system limits. Claude can ask to run a command outside the sandbox, for example after the command fails, and permissions decide whether that request goes through. In the Manual permission mode he sees a prompt, and in a terminal the word "unsandboxed" in its title marks this kind of request. Approving it lets the command leave the sandbox.

Three things can approve such a request with no prompt: auto mode, `bypassPermissions` mode, or a matching allow rule. If Ravi wants to see these requests, he should stay in Manual mode and check whether an allow rule matches the command.